A telecom administrator at a school district reshuffles equipment every summer. Some conference rooms get new phone numbers and calling plans, and others lose theirs. She wants to automate this and asks which permissions to request.

The granular scopes reference in the Zoom plugin, a partner-built Claude plugin in Anthropic's knowledge-work-plugins repository, lists an OAuth scope (a permission string) for each Zoom Phone endpoint. Assigning phone numbers to a Zoom Room uses `phone:write:room_phone_number`, and removing one uses `phone:delete:room_phone_number`. Assigning calling plans to a Zoom Room uses `phone:write:room_calling_plan`, and removing one uses `phone:delete:room_calling_plan`. All four appear only with an `:admin` or `:master` suffix. The `:master` forms look like this:

```
phone:write:room_phone_number:master
phone:delete:room_phone_number:master
phone:write:room_calling_plan:master
phone:delete:room_calling_plan:master
```

Numbers and plans are separate resources here, so her script needs scopes for both.